Denied connections to `browser-intake-us5-datadoghq.com` keep cluttering the firewall log at a small fintech startup, and Lena, the on-call engineer, wants to know what is sending them. They come from session containers in the team's Claude Code self-hosted environment, which runs cloud sessions on runners inside the company network and is in public beta on Team and Enterprise plans.

The host receives Anthropic error-report uploads on port 443. They are sent only when error reporting is enabled for the session's account. Lena can allow the host so the reports go through, or suppress the uploads by setting either of these environment variables:

```
DISABLE_ERROR_REPORTING=1
```

```
DISABLE_TELEMETRY=1
```

One of them is enough. With the uploads suppressed, the host doesn't need a place on her egress allowlist.